Claude Code, Anthropic's terminal-based coding assistant, works on three operating systems: macOS, Windows and Linux. Windows offers two options, since Claude Code runs either natively or inside WSL (Windows Subsystem for Linux). On each of these platforms, a developer installs Claude Code and then starts it by running the `claude` command in the terminal.